**Q: Some of our machines are on older Claude Desktop builds. OK to migrate to the admin console now and update later?**

Update first. Get devices onto Claude Desktop 5.11492.0 or later before they migrate to the Enterprise Admin Console. Releases older than that carry over fewer of a user's items, and updating afterward recovers few of the missing items, or none.

With automatic import on, each device migrates once, at the next app start after the user signs in to your organization. So the update needs to reach a device before its user signs in. In the migration sequence, it comes after you configure the console and before you remove the managed profile.